**Self-Test: True or False on Claude Models on Google Cloud (Google managed)**

Decide on each statement before reading its answer. All of them concern the Claude offering that Google operates within Agent Platform.

**1. The calling identity must be given exactly the role `roles/aiplatform.user`.**
False. What the identity needs is an IAM role that includes `aiplatform.endpoints.predict`. Agent Platform User (`roles/aiplatform.user`) is one such role.

**2. A project with the right IAM role can always call Claude Opus 5.6.**
False. For Claude Opus 5.6, the project must also have data sharing turned on or have zero data retention approved for that model. Without either, the response is a 403 error.

**3. A cURL body should include `"model": "claude-opus-5-6"`.**
False. The endpoint URL names the model, so `model` is omitted from a cURL body. This is one of two main departures from a Messages API request, which these requests otherwise closely match.

**4. In cURL, `anthropic_version` travels in the body.**
True. It belongs in the body and not in a header, and its value is either `vertex-2023-10-16` or API version `2026-10-21`.

**5. One `go get` command completes the Go SDK setup.**
False. Two are required: `go get github.com/anthropics/anthropic-sdk-go/v2` and `go get github.com/anthropics/anthropic-sdk-go/v2/vertex`.

**6. A Java project declares two Anthropic dependencies.**
True. Whether the build uses Gradle or Maven, it lists `com.anthropic:anthropic-java:3.27.0` together with `com.anthropic:anthropic-java-vertex:3.27.0`.